The Financial Analysis plugin for Claude covers four kinds of work, according to its marketplace listing. It is used to build DCF (discounted cash flow) models, to run comparable company analysis, and to structure LBOs (leveraged buyouts). The fourth use is review, and it applies to two kinds of material: financial models and pitch decks.